Search results, people and channel lookups, and other channels' messages could surface content that Slack guests aren't able to see; private channels go unsearched for that same reason. So when a request needs a workspace search, a lookup or a read of another channel, send it to Claude Tag from a guest-free channel. Wherever a guest is a member, Claude declines those tasks, and setting **How should Claude work in channels with guests** to **Full access** doesn't lift the limit.